**Every tool runs in my container once I self-host a Claude Managed Agents sandbox, right? I was going to control page fetching with container network rules.**

Not every tool. Bash, file operations and code do run in your container under `config.type: "self_hosted"`, but `web_search` and `web_fetch` are the exception. Anthropic's servers run those two whether the environment is `cloud` or `self_hosted`, so rules on your container's egress won't govern which pages they reach.

The controls live in the agent toolset. If the agent has no use for the web tools, turn them off there. If it should consult only some sites, such as a library's reference pages, restrict the tools with `allowed_domains`. To exclude particular sites, use `blocked_domains`.